# Walkthrough: The Tool-Calling Loop in the Anthropic Go SDK

A tool-calling loop lets Claude request a function, lets your Go program run it, and returns the output through the Claude API. In the code below, `client` is from `anthropic.NewClient()`, `messages` is the `[]anthropic.MessageParam` history, `tools` is a `[]anthropic.ToolUnionParam`, and `GetCoordinates` is your own lookup function.

```go
for {
	message, err := client.Messages.New(context.TODO(), anthropic.MessageNewParams{
		Model:     anthropic.ModelClaudeOpus5_6,
		MaxTokens: 1024,
		Messages:  messages,
		Tools:     tools,
	})
	if err != nil {
		panic(err)
	}

	messages = append(messages, message.ToParam())
	toolResults := []anthropic.ContentBlockParamUnion{}

	for _, block := range message.Content {
		switch variant := block.AsAny().(type) {
		case anthropic.TextBlock:
			println(variant.Text)
		case anthropic.ToolUseBlock:
			var response interface{}
			switch block.Name {
			case "get_coordinates":
				var input struct {
					Location string `json:"location"`
				}
				err := json.Unmarshal([]byte(variant.JSON.Input.Raw()), &input)
				if err != nil {
					panic(err)
				}
				response = GetCoordinates(input.Location)
			}
			b, err := json.Marshal(response)
			if err != nil {
				panic(err)
			}
			toolResults = append(toolResults, anthropic.NewToolResultBlock(block.ID, string(b), false))
		}
	}

	if len(toolResults) == 0 {
		break
	}
	messages = append(messages, anthropic.NewUserMessage(toolResults...))
}
```

Every pass starts with a request that includes `Tools`. The reply is recorded in the history through `message.ToParam()` before any results are added.

Next, a type switch on `block.AsAny()` sorts the content: `anthropic.TextBlock` is printed, and `anthropic.ToolUseBlock` signals a tool request. For each request, `block.Name` identifies the tool, `variant.JSON.Input.Raw()` provides the arguments as raw JSON for `json.Unmarshal`, and `anthropic.NewToolResultBlock` wraps the output together with `block.ID`.

The length of `toolResults` decides what happens at the end of a pass. An empty slice means the reply contained no tool requests, so the loop breaks. Otherwise all results travel in a single user message, built by spreading the slice into `anthropic.NewUserMessage`, and the loop runs again.